Suppose a team wants Claude to reach one more repository from its Slack channel, and the organization's existing bundles (sets of credentials, domains, repository grants and plugins) don't grant it. In Claude Tag on the Enterprise plan, the channel's manager, a non-Owner delegated to set up that channel, can supply it. What decides the matter is the manager's personal GitHub account, which must be an admin of the repository; otherwise it can't be added. The change is made under **Repositories** on the channel's Configure page.